**Q: I'm new to Anthropic's Long-Horizon Coding Agent Demo and can't find the app's tests in the code I cloned. How is testing organized?**

A: The archived demo, which builds full-stack apps from GitHub issues, tests at three layers:

1. Harness-level end-to-end smoke tests, written in Playwright, check that the deployed preview is reachable. The harness is the system that runs the agent.
2. Tests of the generated app are written by the agent itself as part of building that app.
3. CDK infrastructure tests are also generated by the agent.

You can't find the app's tests because the agent writes them into the generated app on the `agent-runtime` branch, and they are not committed to the harness repository. The harness's own smoke tests live in `e2e-tests/`.